The paid-lever rule of a measured latency search, the staged eval comparison of latency changes for a Claude API workload, decides when a lever that costs extra gets measured. Either of two conditions allows it: the user named a cost limit per task, or the user said speed is wanted at any price. With neither in place, the lever is priced and described as "not tried: above your cost limit". Pairings that could stay within the limit are the exception and can still be measured.